For weeks, Ingrid's block on employees' own Claude Code add-ons worked at her shipping company. Then she added a setting to run the company's policy add-on first, and the block stopped having any effect.

Her add-ons are mods, plugins that run code inside Claude Code. The block is `allowManagedModsOnly`, an option on the built-in guard, which is itself a policy mod that loads ahead of users' mods. The guard's options apply only where the guard loads. An administrator who sets `prependPlugins` in managed settings must name the guard in that list to keep it. Ingrid listed only her own mod. The fix:

```json
{
  "prependPlugins": ["acme-guard@acme-tools", "sec-default@builtin"]
}
```

Claude Code follows the listed order, so her mod runs first and the guard second. Where the guard doesn't load, no option applies, whether `allowManagedModsOnly` or `allowModsToOverrideDenyRules`.